**Users who can't sign in and can't update Claude Desktop**

When an installed Claude Desktop version can't complete sign-in to the organization's own bootstrap server (its configuration endpoint), the fix is to push a newer version through MDM. The app won't fetch an update itself on macOS or Windows if machine-wide device management sets `bootstrapUrl` to that server and no response has been applied yet in the OS user account. Affected users recognize the state by text starting "Your organization’s settings haven’t loaded yet", which appears when they choose **Check for Updates…**.